# True or false: five claims about the Claude Admin API

The Claude Admin API manages an organization's members, workspaces, invites and API keys programmatically. Decide whether each statement holds, then read the answer.

**1. "A provisioning script can issue a fresh API key to each new developer."**

False. Key creation belongs to the Claude Console. For keys that already exist, the Admin API offers three abilities: reading them, renaming them and changing their status.

**2. "Removing a user from the organization shuts off every key that person created."**

False. The outcome varies with the key type, and personal keys, service account keys, workspace API keys and keys in the Claude Code workspace don't all behave alike. A removal can't be treated as a blanket revocation.

**3. "A workspace API key outlives the removal of the member who created it."**

True, with one exception. Workspace API keys continue to work. In the Claude Code workspace, however, each key is bound to its creator and stops working when that member is removed.

**4. "If removing an admin from a Claude Console organization returns a 400 error, a different credential will always fix it."**

False. Console organizations can remove admins through the API when the request uses the right credential, so the credential is worth checking. In a few organizations, though, the request returns 400 with any credential.

**5. "An invite sent on March 1 is still valid on March 30."**

False. Organization invites expire after 21 days, so this one has lapsed more than a week earlier. The period can't be changed, because the expiration isn't configurable.